Keeping issuers editable from automation is a design goal worth settling early in a Workload Identity Federation (WIF) setup on Claude Platform. Through the Admin API, an OAuth caller loses the ability to update an issuer once it backs a rule whose `oauth_scope` falls outside `workspace:developer` and `workspace:inference`, for instance `workspace:manage_tunnels` or `org:admin`. Workspace-scoped rules that share that issuer then depend on a record the API caller cannot change. The suggested remedy is to register a dedicated issuer for the bootstrap rule, which lets a workload manage WIF.